The system prompts release notes for Claude include an entry for Claude Opus 5, reachable at https://platform.claude.com/docs/en/release-notes/system-prompts/overview#claude-opus-5. That entry publishes the system prompt that Claude Opus 5 uses on claude.ai and in the Claude apps. The `#claude-opus-5` anchor at the end of the address points to the part about this model, a legacy Opus release from July 24, 2026.